**Q: After a 400 about `transcripts_storage`, is my workspace left half configured? And what do I do next?**

No partial state is left. With customer-owned storage for Enterprise Frontier Safeguards (beta), when the Admin API attach request refuses the bucket in `transcripts_storage`, the failed check changes nothing, and a `safeguards_storage` sent in that request isn't attached either.

The next step depends on the error:

- `check` is `already_registered`, or the error says storage can't be attached for transcripts yet: contact your Anthropic account team.
- `check` is `transcripts_support`: resending doesn't help on Amazon S3, while on Google Cloud Storage you follow the `message` and resend.
- Any other check: fix what its `message` says and send the request again.